**`ANTHROPIC_API_KEY` is already set on our Go service. That's what checks the signatures on Claude Managed Agents webhooks too, right?**

No, webhook signatures use a key of their own. When the Anthropic Go SDK's `client.Beta.Webhooks.Unwrap` verifies an incoming Managed Agents webhook, the key it verifies with is `ANTHROPIC_WEBHOOK_SIGNING_KEY`. `ANTHROPIC_API_KEY` plays a different part: it is one of the credentials that `anthropic.NewClient()` resolves from the environment for the client.

The signing key does not appear among the call's arguments, which are the raw body and the headers:

```go
event, err := client.Beta.Webhooks.Unwrap(rawBody, r.Header)
```

A service that both calls the API and receives webhooks therefore deals with two names: its API credential, and `ANTHROPIC_WEBHOOK_SIGNING_KEY` for verifying what `Unwrap` parses.